Suppose Claude has explained the same subject in several ways and you want to judge the content. You can compare the explanations to find the most accurate one, search each for misconceptions and factual mistakes, and consider whether the amount of detail fits a person who is learning the subject. Claude Academy's AI Fluency Framework Foundations course groups these checks under Product Discernment, the part of the AI Fluency framework concerned with the quality of AI outputs.